# Reference: where Claude Code 2.1.328 added signals and confirmations

Several items in Claude Code 2.1.328 (November 19, 2026) concerned what the product reports and where it appears.

| Where to look | What the release added |
|---|---|
| `/status` and `claude doctor` | A notice appears when an OpenTelemetry exporter has no endpoint and its data would likely be lost. |
| Claude apps gateway startup | A warning appears when a policy's `maxEffortLevel` is not a valid effort level. |
| VS Code | A notice reports a held message from another session and links to the settings file that can allow it. |
| stderr of `claude -p` text output | A note says that a message from another session was held or dropped, and how to allow it. |
| `/bug` | A Yes or No question comes before sending, so repeated Enters no longer send a report or open GitHub. |

Messaging between sessions gained one more warning. It covers a message from a session that skips permission prompts, which a cloud session may hold and drop.

Operators of self-hosted runners received two orchestrator metrics. To separate a re-opened session's wait from a new session's, read `claude_code_self_hosted_orchestrator_session_queue_wait_by_reason_seconds` in the orchestrator's `/metrics`. To learn how often, and for which cause, Anthropic gave up starting a runner for a session, read `claude_code_self_hosted_orchestrator_sessions_given_up_total`.

The `spawn-runner` hook of a self-hosted runner also gained a way to learn about a session through labels. A session is labeled with `--metadata key=value` on `claude --environment`, and `--hook-label` on `claude self-hosted-runner orchestrator` hands the chosen labels to that hook.